**Q: I grab the first tool request from each Claude response and run it. Doesn't Claude always ask for one tool at a time?**

Not always. Claude Sonnet 5.5 may call several tools in parallel within one assistant turn, so the response can hold more than one `tool_use` block (a request to run a tool). In the Claude Cookbook's meetup example, its thinking treated London weather and tech news as unrelated requests that could be fetched at once. With the Anthropic Python SDK, collect every block and run each of them:

```python
tool_use_blocks = [block for block in response.content if block.type == "tool_use"]

for tool_use_block in tool_use_blocks:
    print(f"Tool name: {tool_use_block.name}")
```

Execute the matching tool inside that loop, answer each block with its own tool result, and send all the results together in a single user turn.